The `k12-check-for-understanding` skill, kept in Anthropic's `anthropics/k12-teacher-skills` GitHub repository, defines two HTML templates in `references/output.md`, one for students and one for teachers. Both share a shell made of `<!DOCTYPE html>`, `<html lang="en">`, `<meta charset="UTF-8">`, a viewport meta tag and a `<style>` block. They differ in title and styling. The student file takes the base styles plus the student rules, and the teacher file takes the base styles plus the teacher rules. Their titles, student first, are:

```html
<title>CFU: [Topic]</title>
<title>CFU: [Topic] — Teacher Guide</title>
```